A fashion label is opening pop-up stores in three capitals on the same day, and its operations dashboard needs all three forecasts in one go. The developer would rather not edit the shared system prompt, which other teams maintain, for a single request.

Parallel tool use in the Claude API, meaning multiple tool calls in one response, can be encouraged from within a specific user message. The request may name the behavior outright:

```text
Please use parallel tool calls to get the weather for Paris, London, and Tokyo at the same time.
```

An explicit ask like this increases the likelihood of parallel calls, and such prompting applies to all Claude models. If Claude responds with three `tool_use` blocks, the dashboard can run them concurrently, since independent, read-only operations are usually safe to run in parallel. It then sends one `tool_result` per call, matched by `tool_use_id`, all in the next user message.